For Claude's customer-managed encryption keys (CMEK), Anthropic has to wrap and unwrap other keys with your Azure Key Vault key and read its metadata. That access is granted to the `anthropic-cmek-client-us` service principal on the individual key, not on the vault, through the Key Vault Crypto Service Encryption User role. The portal route is the key's **Access control (IAM)** tab. In the Azure CLI, `<sp-object-id>` is the principal's `id`:

```bash
VAULT_ID=$(az keyvault show --name <your-vault-name> --query id -o tsv)

az role assignment create \
  --role "Key Vault Crypto Service Encryption User" \
  --assignee-object-id <sp-object-id> \
  --assignee-principal-type ServicePrincipal \
  --scope "${VAULT_ID}/keys/<your-key-name>"
```